What would move the stock up or down once results are out, and where bulls and bears disagree, are two of six points an earnings preview raises on its opening page. The other four are the EPS estimate versus consensus, the revenue estimate versus consensus, expectations for forward guidance, and the most important sub-headline metric. These appear as bullets alongside 2-3 short paragraphs. Together they form the executive thesis on page 1 of the report template in S&P Global's earnings-preview-beta skill.